Requests from a theatre stage-management assistant on Claude Opus 5.5 pass through a partner cloud's proxy, and the hint its developer hoped to read about lost reasoning rarely arrives. That hint is the `anthropic-thinking-prefix-mismatch` response header, which is unpublished, may change without notice, and is not guaranteed to be forwarded by such a proxy.

He can locate the edit himself. Under preserved thinking, each `thinking` block is bound to three parts of the request, so his client hashes those same three before sending: the canonical `system`, the `tools` keyed by name, and the `messages` up to each thinking block being replayed. Logged per request, these hashes form a digest. Scanning one conversation's log, he looks for the request where the digest changed, which is the request following the edit. No header is needed for that search.